Each legal entity gets its own check against Anthropic's zero data retention (ZDR) eligibility list. Subsidiaries and government agencies are included in that rule. A match on a parent company doesn't carry over to related entities unless Anthropic confirms it in writing. For the domain comparison, a company building on Claude Platform uses the customer's primary domain and disregards personal email domains such as `gmail.com`.